**Reference cards: Claude Managed Agents components on Claude Models on Google Cloud (Anthropic managed)**

Claude Models on Google Cloud (Anthropic managed) is the Claude API, operated by Anthropic and reached through a Google Cloud project. Claude Managed Agents is available there, but support differs by component. Each card gives one component's status on this offering.

**Cloud sandbox (beta).** Available. A cloud environment is where a session must run if it uses memory stores.

**Self-hosted sandbox (beta).** Available, with two gaps. Memory stores can't be used inside one, and none of the pre-built workers supports this offering.

**Memory store (beta).** Available, except in self-hosted sandboxes. When a session depends on a memory store, run the session in a cloud environment.

**Pre-built self-hosted worker.** Not supported. The `ant` CLI ships a ready-made worker for self-hosted sandboxes, and so do the Python, TypeScript, and Go SDKs. All four lack support for Claude Models on Google Cloud (Anthropic managed), so changing SDK language among them doesn't help.

**Custom worker.** The replacement for the pre-built workers. You implement it yourself, and it calls the Environments Work endpoints directly. It needs the IAM roles and permissions for environments.

**MCP connector (beta).** Available, and it also works with Claude Managed Agents.

**MCP tunnels.** Not available. Keep this card apart from the previous one, because the names are similar and the answers are opposite.

**Workload authorization grants (beta).** Not available.

**Linked billing (beta).** Not available. Google Cloud handles billing for this offering.